**One-off script: dump a session's events and exit**

*I have a Claude Managed Agents session and want a debugging script in TypeScript. Must it subscribe to SSE?*

A stream isn't required. The SDK has a `list` method under `client.beta.sessions.events` that fetches a session's events on demand:

```typescript
const events = await client.beta.sessions.events.list(session.id);
for (const event of events.data) {
  console.log(`${event.type}: ${event.id}`);
}
```

Pass the session ID and await the response. The events sit on its `data` property, so iterate `events.data` with an ordinary `for...of`. Every entry has a `type` and an `id`, and the snippet prints one line per event. Calling `list` is the polling approach, while `client.beta.sessions.events.stream(session.id)` is the method for reading events live.